**A wildcard origin on public MCP metadata**

When a document holds nothing but public, read-only metadata about a remote Model Context Protocol (MCP) server, opening it to every origin is considered acceptable. In HTTP terms, the CORS header reads:

```http
Access-Control-Allow-Origin: *
```

This allowance applies to MCP Server Cards and rests on cards containing only that kind of data. It comes from the security implications of SEP-2127, created on 2026-01-21 and now a Final historical record, which leaves the normative CORS rules to the extension's repository, `experimental-ext-server-card`.